**Q: Getting a 400 on `user.message` in a Claude Managed Agents session that accepted messages a minute ago. Why?**

Look at the session's stop reason. If it is `requires_action` (a call is waiting on your client) or `budget_reached` (the session paused at its budget), only settle events are accepted, and a `user.message` is rejected with a 400. At the budget cap, the settle events are `user.tool_confirmation`, `user.tool_result`, `user.custom_tool_result` and `user.interrupt`.

For `requires_action`, answer the pending call, for example with `user.custom_tool_result` or `user.tool_confirmation`. Async tools change this case: when they are in use, a session waiting on the client usually does accept a `user.message`.